**What the Claude API sends when Claude's script reaches your tool**

During programmatic tool calling (code execution version `code_execution_20260120` or later), Claude's Python script stops at a line that needs your tool:

```python
rows = json.loads(await query_database({'sql': '<sql>'}))
```

The API then hands control to your client. The script's text sits in `input.code` of a `server_tool_use` block named `code_execution`. A `tool_use` block carries the request for `query_database`, and its `caller.tool_id` matches the server block's `id`. The `container` object supplies `id` and `expires_at`, and the response ends with `stop_reason: "tool_use"`.